**`inferenceGatewayAuthScheme: "sso"` is deprecated**

`inferenceGatewayAuthScheme: "sso"` is a deprecated Claude Desktop setting that you may still come across in configurations for single sign-on to an LLM gateway. Replace it with `inferenceCredentialKind: "interactive"`. For sign-in through an identity provider such as Entra ID or Okta, `inferenceGatewayOidc` must be supplied too. Claude Desktop's configuration changelog records which app versions read the deprecated value.